Nothing changed for one group of Claude Code users when Anthropic announced on August 7, 2026 that auto mode was becoming the default on Pro, Max, Ultra, and Team plans. These users would not be moved to auto mode, the permission mode that routes each tool call through a classifier, because a default had already been chosen for them. The group was people whose Team admin had set a default permission mode in managed settings.